At a manufacturing plant, technician Greta installs a Windows remote-support app on a shop-floor PC. It worked in the office, but here its Zoom sign-in returns error 5 on some tries and simply times out on others.

Error 5 is `AUTHRET_NETWORKISSUE`, the Zoom Windows SDK's authentication result for a network problem. For that code or a timeout, the authentication guide in the Zoom plugin (Anthropic's knowledge-work-plugins repository) suggests five checks. Greta first checks the internet connection, then opens a browser on the same PC to verify that zoom.us is reachable. Next she looks at the Windows Firewall settings. If the machine is behind a corporate proxy, the app may need proxy configuration.

The last suggestion is to disable antivirus software temporarily, as a test. A sign-in that succeeds only during that test points Greta to the antivirus as the obstacle.